The HTTP wrapper behind a fitness-coaching app builds every Claude request by hand. Members keep one chat open for months, so the developer wants to stop trimming history manually and let the API condense it, and she is listing what the wrapper must send.

Threshold compaction does this: the Messages API writes a summary of older context partway through a request once a token threshold is reached. Because the feature is in beta, the request body alone is not enough. The Messages API requires a beta header with this exact value:

```text
compact-2026-01-12
```

The body opts in separately, with a `compact_20260112` edit in `context_management.edits` on the `/v1/messages` call. The two identifiers look alike but differ: the header uses hyphens, while the edit uses an underscore and an unbroken date. A supported model, such as Claude Sonnet 5, is also needed.